**Q: I figured that once Claude Science was working on my cluster over SSH, I could quit the app and shut my laptop. Is that right? And are my Slurm jobs sandboxed?**

No on both counts. While Claude works on a machine connected over SSH, your own computer has to stay awake and the Claude desktop app has to stay open.

As for isolation, Claude launches your own programs and your Slurm jobs as shell commands, and over SSH those have no sandbox, meaning nothing limits them to certain files or sites. They run as you, so Claude can do anything on that machine that your account can, including changing and deleting files.